**How to digitize a handwritten recipe in the Claude app**

Claude has vision capabilities, meaning it can analyze and understand images such as photos, screenshots, diagrams and handwritten notes. A photographed recipe card is therefore enough input for Claude to extract the text, add context about ingredients or techniques, and build a digital recipe card to use and share.

1. **Get the card into a file.** A JPEG photo works, and Claude supports various upload formats. A worn card is still worth trying, because Claude can read the handwriting, interpret abbreviations and understand the recipe's structure even when the original is faded or damaged.
2. **Upload it.** Click the (+) button in the chat bar to browse your files, or drag and drop the file into the chat box area.
3. **Choose the kind of result.** You can ask for a clean, typed version of the recipe, or for a formatted card that keeps the vintage character of the original while making it readable.
4. **Say what should be cleaned up.** Old family recipes often give loose quantities and terse directions. Claude can convert vague measurements into precise amounts and write out clear steps when you ask for that.

A prompt that covers the reading and the cleanup:

> Read this recipe and turn it into something I can share with family. Decode the handwriting, convert vague measurements into precise amounts, and write clear steps.

Add one more sentence to state your choice from step 3, for example: "Format it as a card that preserves the recipe's vintage character while keeping it readable."